The head of developer productivity at an insurance firm must decide who gets a new AI coding tool first. Should it be five volunteers, one whole department, or a random sample? For a Claude Code rollout, Anthropic's guide "Scaling agentic coding across your organization" recommends beginning with a pilot group of 20-50 developers who are already comfortable with AI-assisted tools.

How he regards the group matters too. The guide says these developers are not just early adopters but the organization's "future agentic coding champions." That fits the roles the guide gives them later: they mentor colleagues at the kick-off hackathon and evolve into internal consultants as adoption grows. So he asks team leads to name developers who already work comfortably with AI-assisted tools, and he builds a group within the 20-50 range.